For a commerce business, the largest single inflow is often Shopify payments, and their settlement delay is worth modeling. Two ledgers of record can also feed the forecast: NetSuite, with receivables, payables, fixed costs and the cash balance drawn from reports and SuiteQL, and Xero, with aged receivables, bills, bank balances, currency and financial year. None of these alters the forecast logic; each is an additional leg into one model. The full mapping is in `reference/v2_sources.md` of the cash-flow-snapshot skill in Anthropic's small-business plugin.